An `s3:prefix` condition limits `s3:ListBucket` to a single prefix of an Amazon S3 Case bucket in Enterprise Frontier Safeguards (beta). Use it because the rest of `transcripts/`, outside `transcripts/flagged/`, can hold requests that don't lead to a Safety Case, Anthropic's request to investigate messages. Read access also takes `s3:GetObject` on the prefix and `kms:Decrypt` on the bucket's key. Anthropic recommends granting access prefix by prefix, so that people who triage alerts don't see prompts and responses.